Three contracts at no charge, followed by $0.50 for every further contract: that is the price given for a Claude marketplace plugin that reads documents such as leases, mortgages and insurance policies and lists the deadlines it finds. The fourth contract is the first one that costs money. These terms belong to Revalidata Contracts, whose listing words them as "The first 3 contracts are free, then $0.50 each."